**Dumping a whole request body to a log (Inference hooks)**

Writing each incoming upload request verbatim to a general-purpose log can put personal data there. Details about the acting member, the name of the file, and the file's own contents can all contain it. An AI security server should exclude them from such logs. In the file frames sent by Inference hooks, a Claude Enterprise feature with file checks in beta, the fields to exclude are `actor`, `file_name`, and `content`.